Callers to a retail bank wait on hold to check a balance or replace a lost card, and many speak languages the night shift doesn't cover. The contact center manager wonders whether her department is a sensible place to try automation first.

Anthropic's October 30, 2025 article "Building AI agents for financial services" calls customer service a natural starting point because the area has already proven successful. It noted that multilingual virtual assistants handled hundreds of millions of interactions annually, serving millions of users across different language groups. It also says customer service agents, which are autonomous AI systems, automate routine tasks such as balance inquiries and card replacements. According to the article, this reduces wait times while delivering 24/7 responses and suggesting relevant products.